After an Anthropic SDK upgrade, a freight-tracking team sees two failures. Their internal gateway rejects calls to Claude as having no key, and a test stub that checks request headers stops matching.

Both failures have one cause. The SDK and CLI versions for Claude API version `2026-10-21` send the API key as `Authorization: Bearer <key>` and no longer put it in `X-Api-Key`. The Claude API takes a key in either header, but the team's gateway and stub look only at the old one.

For the gateway there are two options: change it to read or set `Authorization` wherever it used `X-Api-Key`, or have the application send the key in `X-Api-Key` itself. The team should also search its own program for code that reads `X-Api-Key` and update it. Middleware, log filters and test stubs are the kinds of code to check.